The founder of a greeting-card app estimates costs by counting the tokens in each four-line verse that customers see. With Claude Opus 5.6 (`claude-opus-5-6`), billed output runs above that estimate.

The estimate leaves out thinking, which is on for every Claude Opus 5.6 request. Thinking tokens are billed as output tokens even when their text isn't returned, and by default `thinking` blocks come back empty. These tokens also count toward `max_tokens`, so the limit has to cover the thinking as well as the verse.

Lowering the effort level, which controls how much the model thinks, is the way to spend fewer of them. The default is `medium`, and this Python request uses `low`:

```python
client.messages.create(
    model="claude-opus-5-6",
    max_tokens=4096,
    output_config={"effort": "low"},
    messages=[{"role": "user", "content": "Write a retirement card verse."}],
)
```